**Q: If I fork a worktree session with `--fork-session`, the fork lands in the same worktree, doesn't it? I'm worried the two will step on each other.**

Claude Code doesn't move the fork there. With `--fork-session`, the forked session starts in the directory you launched Claude from, and Claude Code leaves the original session's worktree untouched.

That differs from an ordinary resume, where Claude Code returns a session that ended isolated in its worktree, and that you didn't exit, to that worktree. For a fork, the launch directory decides where it works. If you launch from the main checkout, the forked session starts in the main checkout, so pick your starting directory with that in mind.